Recommendations covering mappings, goals, page groups and segments are represented by four tools in a Claude marketplace plugin: recommendMappings, recommendGoals, recommendPageGroups and recommendSegments. The plugin that lists them is Contentsquare, described on claude.com as an experience analytics platform for digital businesses, which users can add to Claude and query in natural language.